An Admin API key that predates the moment the Compliance API was turned on cannot retrieve Access Transparency events, which log views of covered content by Anthropic employees. The working sequence is to enable the Compliance API first and create the Admin API key afterward. A Compliance Access Key is the other accepted credential. Either one is used to read the events from the Compliance API Activity Feed.